A mistyped subdomain in a connector URL stops a request before it gets to the proxy of a Claude Enterprise MCP tunnel, because names that the install doesn't know go no further. There are two remedies: edit the URL, or add a route for that name. Check every install, since each one needs a matching route. With Docker Compose there is a second place to look: the subdomain must be in `config/tunnel-client.yaml` too, under `servers`. Research preview tunnels are covered only from release 3.0.0.